A data engineer at a seed company gives her agent trial results stored in S3. One morning the agent does nothing after her message, so she writes a loop that posts the same message again whenever the sandbox fails to come up.

That loop should go. With Managed Agents on Amazon Bedrock (beta), a session that has an `s3_mount` or `s3_object` resource handles the Send Events request (`POST /anthropic/v1/sessions/{session_id}/events`) without waiting for the sandbox. The request tries to start the sandbox if none is running, but it succeeds even when the sandbox does not start. Messages that the session accepted are kept in that case, so they should not be sent again.

A successful response is therefore no proof that the sandbox is running. She can watch for `session.error` events, which report problems such as a failed mount or copy.